The application's config or code is the authority on which credential variable and base URL a billed Claude API test run should use. The shell is not, because in a Claude Code session it may hold Claude Code's own values. For an unattended run the rule is strict: if the code does not settle which credential and base URL the application uses, that billed run does not happen.